A fitness-coaching backend in C# wraps each Claude API call in a span of its own called `build_workout`. The developer sees the Anthropic SDK's spans in the console, yet his wrapper never appears. His tracing setup lists only the SDK's source name.

An OpenTelemetry tracer provider collects spans from the sources added to it. When Anthropic C# SDK calls are wrapped in spans from your own `ActivitySource`, that source's name must be added with `AddSource` too, next to `com.anthropic.sdk.csharp*`:

```csharp
using var tracerProvider = Sdk.CreateTracerProviderBuilder()
    .AddSource("com.anthropic.sdk.csharp*")
    .AddSource("MyService")
    .AddConsoleExporter()
    .Build();

AnthropicClient client = new();
var source = new ActivitySource("MyService");

using (source.StartActivity("build_workout"))
{
    var message = await client.Messages.Create(parameters);
}
```

The string given to `AddSource` is the one given to the `ActivitySource` constructor, `"MyService"`. His span then contains the SDK span, which contains the API span.